A machine learning engineer needs agents to use one specific Python library correctly, and he wants it ready in their workspace from the start. The Research Desk workshop, in Anthropic's anthropics/cwc-workshops repository, handles this on Claude Managed Agents for `edgartools`, the library its agents use to read SEC filings.

The know-how comes from a custom Skill, `skills/edgartools/SKILL.md`, which teaches the agents the `edgartools` API. It is uploaded via the Skills API at provision time, the one-time **Setup → Provision the desk** step in the app, and it is attached to the analyst agents. The library itself comes from the environment, a cloud container with `edgartools` preinstalled. Networking in that container is limited to SEC and package hosts.